**How do I make my mod check reject things when it errors out?**

*Hi all! Fairly new to Claude Code mods. My policy mod vets users' mods as they load, and I just learned a crash in my check lets them in. How do I flip that?*

Two changes do it. First, pull the logic out of your `plugin.register` hook (the event that fires before another mod loads) into a named function, for example `checkMod`. Second, chain a `.catch` handler onto the registration in your JavaScript hooks file:

```javascript
on('plugin.register', checkMod).catch(async ($, e, next) => {
  if (e.tier !== 'user') return next(e)
  if (e.provides && !next.called) return next({ ...e, provides: { ...e.provides, modules: [] } })
  return { refuse: 'Acme policy check failed, so this mod was not loaded' }
})
```

The handler runs when `checkMod` throws, and a user's mod then doesn't load, which is called failing closed. One limit applies: a check that exceeds its time limit can't be counted on to reach this handler.